**Q: I assumed every field I store in the BM25 index has to be searchable, IDs included. Is that how the Claude Cookbook sets it up for contextual retrieval?**

No. In the Claude Cookbook guide "Enhancing RAG with contextual retrieval" (September 13, 2024), the Elasticsearch mappings index only two fields for search: `content`, the raw chunk, and `contextualized_content`, the context generated for it. Both are `text` fields with the `english` analyzer. The three identifier fields are declared with `"index": False`:

```python
"mappings": {
    "properties": {
        "content": {"type": "text", "analyzer": "english"},
        "contextualized_content": {"type": "text", "analyzer": "english"},
        "doc_id": {"type": "keyword", "index": False},
        "chunk_id": {"type": "keyword", "index": False},
        "original_index": {"type": "integer", "index": False},
    }
},
```

Note the types in this Python dict: `doc_id` and `chunk_id` are `keyword`, while `original_index` is `integer`.